**Handing several tools to a Go runner**

A travel assistant has one tool for weather and another for flight status, and both should be available to Claude in the same run. In the Anthropic Go SDK, tools for the beta tool runner are collected in a slice and passed ahead of the runner settings, separately from the message parameters:

```go
tools := []anthropic.BetaTool{weatherTool, flightTool}
runner := client.Beta.Messages.NewToolRunner(tools, runnerParams)
```

The slice type is `[]anthropic.BetaTool`, `runnerParams` is an `anthropic.BetaToolRunnerParams`, and the method receiving them in that order is `client.Beta.Messages.NewToolRunner`.